# Federation rules in Workload Identity Federation

Workload Identity Federation (WIF) on Claude Platform has three kinds of resources that the Admin API can manage. A federation issuer (`fdis_...`) registers an OIDC identity provider with an organization. A service account (`svac_...`) is the non-human identity that a federated token acts as. A federation rule, whose ID begins with `fdrl_`, connects the two by binding an issuer to a service account. When a JWT from that issuer satisfies the rule's match conditions, it can mint a token that acts as the rule's target.

## Where a rule applies

A rule also determines the workspaces in which it can mint tokens, and the create request must say something about them. It carries either a `workspace_id`, which enables the rule in that workspace at creation, or `applies_to_all_workspaces: true`.

The workspace chosen at creation is a starting point. Further workspaces are added later through the rule's `workspaces` subresource.

## Endpoints for an existing rule

| Task | Method and path |
| --- | --- |
| Read one rule | `GET /v1/organizations/federation_rules/{rule_id}` |
| Update one rule | `POST /v1/organizations/federation_rules/{rule_id}` |
| List the rule's workspaces | `GET /v1/organizations/federation_rules/{rule_id}/workspaces` |
| Add a workspace | `POST /v1/organizations/federation_rules/{rule_id}/workspaces` |
| Remove a workspace | `DELETE /v1/organizations/federation_rules/{rule_id}/workspaces/{workspace_id}` |

Updates to a rule use `POST` on the same path that `GET` reads from. The workspace list differs from the list of rules in one respect: it returns every workspace in a single response and is not paginated.